**Q: Two odd lines on a supplier bill: sales tax on goods I'm going to resell, and a freight charge for job materials. What does the ap-processor skill do with each?**

Both appear among the categories that routinely go wrong in the coding rules of the ap-processor skill, part of Anthropic's small-business plugin. Sales tax on a resale purchase is to be flagged, because the owner may be paying tax they are exempt from. Freight on materials for a job is to be coded as job cost, together with the materials, because freight parked in overhead hides real job cost. The plugin itself does not give tax advice, so the flagged tax is something for you, and where appropriate a qualified professional, to review.